Amazon S3 in the stack's region has to be the route whenever the verify, transcripts or review role encrypts or decrypts with the key of an Enterprise Frontier Safeguards (EFS) customer-held bucket on Claude Platform. The CloudFormation template allows `kms:GenerateDataKey` and `kms:Decrypt` only if `kms:ViaService` equals `s3.${AWS::Region}.${AWS::URLSuffix}`, in a statement named `EncryptAndDecryptThroughS3` on each role. Describing the key follows another rule: the verify role can do it with no `kms:ViaService` condition, through the `kms:DescribeKey` grant in `DescribeBucketKey`.